**Finding session time left and the weekly reset in Claude**

Two common questions are how long the present five-hour session still runs and when the weekly allowance resets. On Pro, Max, Ultra, Team and seat-based Enterprise plans, Claude answers the first under Current session, which also reports the share of the session limit used, though no five-hour limit appears for verified Ultra accounts. Weekly limits answers the second for all models, and for Fable when it is part of the plan. Both sit at the top of Settings > Usage, in the section named Plan usage limits.